**From basics to subagents: three Claude Agent SDK demos**

Anthropic's repository `anthropics/claude-agent-sdk-demos` contains sample applications for local development, none of which should be deployed to production or used at scale. Three of them illustrate different ways of structuring an agent's work.

The first is Hello World, found in the `hello-world` directory. Its purpose is modest: it is a simple getting-started example for learning the basics of the Claude Agent SDK.

Hello World V2 shares the name but has a more specific subject, the V2 Session API, identified by the prefix in `unstable_v2_*`. Rather than relying on one `query()` generator, this API splits the work into two calls, `send()` and `stream()`. The demo's examples show patterns for multi-turn conversation and for session persistence, so it is the one to open when a conversation spans several turns.

The Research Agent moves from one conversation to many cooperating agents. It is a multi-agent research system that coordinates specialized subagents, and its flow has three stages. A research request is first divided into subtopics. Researcher agents are then spawned in parallel to search the web. Finally, their findings are synthesized into a detailed report. The demo also shows detailed subagent activity tracking.

A developer asking how the SDK works at all can begin with Hello World. Questions about `send()`, `stream()` or persistent sessions point to Hello World V2, and questions about parallel subagents point to the Research Agent.